**While testing my TypeScript driver for Claude's browser tool, `navigate` got the string "reload" where I expected an address. Bug?**

That is expected. In the SDK browser toolset (beta, Python and TypeScript), `input.url` for `navigate` is `"back"`, `"forward"`, `"reload"`, or a URL, and your driver has to handle all four. A real URL arrives after your URL policy allows it, exactly as Claude wrote it, so it may lack a scheme. The example's `backend.goto`, part of the automation wrapper you write, adds `https://` in that case, matching what the example policy does. Return the page's `url`, `status` and `title`:

```typescript
protected override async navigate(
  ctx: BetaToolsetCallContext,
  input: BetaBrowserNavigateInput
): Promise<BetaBrowserNavigateResult> {
  const page = await this.backend.goto(input.url, input.tab_id);
  return { url: page.url, status: page.status, title: page.title };
}
```

The SDK doesn't check schemes, so refuse any you don't intend to open, such as `file:` or `javascript:`.